Vaisala Xweather, a weather plugin in the Claude marketplace, lists 21 tools. All of them follow one naming pattern: each name begins with the prefix `xweather_get_`, followed by words for the subject. Examples include `xweather_get_current_weather`, `xweather_get_forecast_weather`, `xweather_get_historical_hail` and `xweather_get_raster_maps`. No tool on the listing departs from that prefix.